Before a customer starts a session and an agent joins it, two pieces of preparation typically come first: each side's page has the SDK initialized, and then role-specific JWT tokens are generated. The two pages involved are the customer's and the agent's. These are steps one and two of the typical session flow for the Zoom Cobrowse SDK, as the Zoom plugin's cobrowse-sdk skill describes it in Anthropic's knowledge-work-plugins repository.